**Q: What's the command for adding Claude to a Slack channel?**

For Claude Tag, which is Claude as a member of your team's Slack workspace, go to the channel where you want it and type this in the message box:

```
/invite @Claude
```

A channel you already work in is a good first choice. After the invite, tag Claude with a short question about the channel's recent work, and it should reply in that thread. If nothing comes back, ask whoever manages Claude Tag for the channel to turn Claude on for it, then try once more.